`lesson.json`, the lesson content file of the `k12-lesson-plan-creation` skill in Anthropic's anthropics/k12-teacher-skills repository, feeds every output path. On the Word path it is rendered block by block. Otherwise, Claude Docs and Design pages are made from it. When working on the canvas, Claude is told by the skill to render each block however serves the page, and to do itself whatever the Word renderer does automatically, such as sizing answer boxes and drawing ruled lines.